**Directing several Claude Code sessions in plain language**

To steer a group of Claude Code sessions working in parallel, describe what you want in ordinary words to one of them. That session works out coordination, hands out tasks and delegates to the others according to what you said. It is called the lead, the sessions it directs are teammates, and the whole arrangement is an agent team. The feature is experimental and stays off until `CLAUDE_CODE_EXPERIMENTAL_AGENT_TEAMS` is set to `1`.